A help-desk technician is handling two reports from Windows machines with Git Bash installed. Both users blocked the Bash tool entirely in Claude Code and ended up with no shell. One user on an older release saw no message, and the other saw one when an interactive session started.

The Claude Code version explains the difference. Before v2.1.287, denying Bash turned the PowerShell tool off the same way without printing a warning. Before v2.1.305, an interactive session printed the "Denying Bash also turns off the PowerShell tool" warning on stderr at startup, as non-interactive mode with text output does. From v2.1.305, an interactive session writes it only to the debug log, so a silent start doesn't show that PowerShell is on. The warning's fix is `CLAUDE_CODE_USE_POWERSHELL_TOOL=1`.